Error codes on the Claude API's zero data retention (ZDR) eligibility list requests (beta `platform-efs-attestation-2026-11-05`) each have a specific meaning. On the download request, 429 appears once an organization goes beyond five downloads a minute, and the remedy is to wait 60 seconds. A 404 on download means you should find the newest version again and use its ID. Two codes apply both to listing versions and to downloading: 403 says that the credential lacks the role these requests need (developer or higher), and 503 should be followed by another try.